follow-competitor-shops, a skill in the Competitor Shop Tracker for Etsy plugin from the Claude marketplace, does three things. It saves Etsy shops to follow, it shows the followed shops along with their latest public figures, and it stops following a shop. Its description says to use it when a seller wants to track, monitor or watch a competitor shop.